**Q: Can I tell from Claude Code's hook telemetry whether someone launched with `--safe-mode`?**

Yes, as long as the client is Claude Code v2.1.169 or later. Three hook-related OpenTelemetry events carry a `safe_mode` attribute:

* `claude_code.hook_registered`
* `claude_code.hook_execution_start`
* `claude_code.hook_execution_complete`

The value is `"true"` for a session that was started with the `--safe-mode` flag and `"false"` for any other session. You can filter on it to separate safe-mode sessions from normal ones in a hook inventory or in hook execution results. Because the attribute needs v2.1.169, don't interpret a missing `safe_mode` value from an older client as `"false"`.